**Q: `claude remote-control` quits with an error, but `claude --remote-control` opens a normal Claude Code session that has Remote Control switched off. Why the different behavior?**

That pair of results is how Claude Code reacts when you have no eligible login. Remote Control, the feature for continuing a local session from claude.ai/code or the Claude mobile app, needs you to be signed in through claude.ai. Without that, `claude remote-control` exits with an error, whereas `claude --remote-control` still starts an interactive session and leaves Remote Control off. To sign in, start Claude Code:

```bash
claude
```

Then enter `/login` and authenticate through claude.ai. You need a Pro, Max, Ultra, Team or Enterprise plan, as API keys aren't supported.